**Questions and answers: when launch-review routes work elsewhere**

The launch-review skill belongs to the product-legal plugin in Anthropic's claude-for-legal GitHub repository. It reviews product launches, and at several points it sends work to another skill or pauses over who will receive the memo.

*What happens when a launch comes with a lot of marketing?*
The skill hands the marketing off to the marketing-claims-review skill, provided the marketing is substantial.

*And when one finding is too complex for the memo?*
A finding that needs depth is passed to the feature-risk-assessment skill.

*What if the launch contains AI?*
Claude is instructed to flag the AI component and run a triage command from a different plugin at the same time as the framework walk:

```
/ai-governance-legal:use-case-triage [feature]
```

The purpose of the flag is to make sure the AI review is never skipped, even when the PRD (product requirements document) is vague.

*Can the finished review be posted to a company-wide list?*
The skill's destination check treats that as waiving privilege protection. The same holds for public channels, counterparties or opposing counsel, vendors, and, for work product, clients.

*What does Claude do if such a destination is named?*
It is told to flag that the destination looks outside the privilege circle and to offer three options: (a) the privileged version for legal only, (b) a sanitized version for the broader channel, or (c) both.

*Why not just mark the memo as privileged?*
A header will not protect text that lands outside the circle. The skill specifically tells Claude not to apply one silently and then help paste the memo there.